A log-triage daemon written in Go already runs with AWS credentials in place. Its maintainer wants it to ask Claude Opus 4.6 about odd entries with US routing, and he has begun writing glue code to pass keys around manually.

Anthropic's Go SDK makes that unnecessary for Amazon Bedrock's `bedrock-runtime` endpoint. The `bedrock` package supplies `WithLoadDefaultConfig`, an option for `anthropic.NewClient` that relies on the default AWS credential provider chain.

```go
import (
	"context"

	"github.com/anthropics/anthropic-sdk-go"
	"github.com/anthropics/anthropic-sdk-go/bedrock"
)
// ...
	client := anthropic.NewClient(
		bedrock.WithLoadDefaultConfig(context.Background()),
	)

	message, _ := client.Messages.New(context.Background(), anthropic.MessageNewParams{
		Model:     "us.anthropic.claude-opus-4-6-v1",
		MaxTokens: 256,
		Messages: []anthropic.MessageParam{
			anthropic.NewUserMessage(anthropic.NewTextBlock("Hello, world")),
		},
	})
```

Routing comes from the `Model` field: `us.` picks the US regional endpoint (CRIS), and the request must go to a covered region such as `us-west-2`. He should pin an SDK version that predates the `2026-10-21` API version default, which models numbered 4.6 or lower don't support on Bedrock.